**Calling Create Invite with curl**

The Claude API's Create Invite endpoint, POST `/v1/organizations/invites`, can be called from a shell with curl. This command invites `user@example.com` to the organization with the `user` role:

```bash
curl https://api.anthropic.com/v1/organizations/invites \
    -H 'Content-Type: application/json' \
    -H 'anthropic-version: 2026-10-21' \
    -H "Authorization: Bearer $ANTHROPIC_API_KEY" \
    -d '{
          "email": "user@example.com",
          "role": "user"
        }'
```

Three headers go with the request: the content type, the API version and the bearer token read from the `ANTHROPIC_API_KEY` environment variable. The `-d` argument holds the JSON body. Both Console and API organizations and Claude Enterprise organizations accept the `user` role.